Because the person reads the reply, a quote or cost sheet that lives only in a file has been neither seen nor checked. Each document therefore has to appear whole in the reply, with an optional Word or Excel copy (never `.txt`) alongside it. Handoff records for other skills get saved and summarised instead of dumped as raw YAML, and Claude asks whose name goes on an approval rather than reading it from the account. These output instructions to Claude come from rfq-to-quote, a skill in the Claude for Manufacturing plugin.